**Plan-validate-execute: four benefits**

The plan-validate-execute pattern in Agent Skills has Claude produce a structured plan that a script checks ahead of execution. Four properties make it effective:

- **Catches errors early:** validation finds problems before changes are applied.
- **Machine-verifiable:** scripts provide objective verification.
- **Reversible planning:** Claude can iterate on the plan without touching originals.
- **Clear debugging:** error messages point to specific problems.

All four follow from placing a plan file and a validation script between Claude's analysis and the real changes.